First look up, then generate: a query arrives, relevant material is pulled from a knowledge base according to the input prompt, and that material goes into the language model's context window (its working memory) alongside the original query. The lookup need not be performed by the model. With tool use and a retrieval function, however, the model can carry it out itself. This runtime sequence is retrieval augmented generation, or RAG.